The default form of the `Anthropic` constructor in the Claude API TypeScript SDK takes no arguments and resolves its credentials from the environment. It can draw on `ANTHROPIC_API_KEY`, or `ANTHROPIC_AUTH_TOKEN`, or a profile from `ant auth login`. For local development this form is preferred, and a key should not be hardcoded.

```typescript
import Anthropic from "@anthropic-ai/sdk";

const client = new Anthropic(); // credentials come from the environment
```